Kenji keeps a text file of long prompts explaining how to approach each month-end job, and he pastes one into Claude whenever close begins. The Finance plugin for Claude gives him a starting method for variance analysis, reconciliation, journal entries, and other close tasks before he has written any instructions. Each method is a skill, meaning a written procedure that Claude follows for one task. After he adds the plugin, he can call a skill in any chat by typing / followed by its name:

```
/reconciliation
```

His team handles some steps in its own way, and the plugin allows for that: he can customize it so that its skills follow the team's process.